**Q: One turn has three browser actions plus a call to another tool. The first browser action fails. What still runs?**

With the tool runner in the Anthropic Python SDK (`beta.messages.tool_runner`), only the other tool does. The runner executes a turn's `browser_toolset_20260801` actions in order and stops at the first one that fails or is refused, so the second and third browser actions are skipped.

A refusal counts the same as a failure. If your `url_policy` rejects a `navigate`, or your `confirm` callback declines a call, the browser actions after it in that turn do not execute. The stop applies only to the browser toolset's actions, and other tools called in the same turn still run.